Tomás has just taken over the CI images at a logistics company. A developer forwards him a Claude Code error that calls one plugin catalog "seed-managed", yet nobody on the team remembers choosing that label, and he wants to know where it comes from.

In Claude Code, a marketplace is a catalog that plugins are installed from. It counts as seed-managed when an operator pre-populated it through `CLAUDE_CODE_PLUGIN_SEED_DIR`. Someone who prepared the image before Tomás filled the marketplace that way, so `CLAUDE_CODE_PLUGIN_SEED_DIR` is the name to search for in the image's setup.

The status has consequences for developers. Claude Code treats the marketplace as read-only, `claude plugin marketplace update <name>` fails on it with `Marketplace '<name>' is seed-managed (<dir>)`, and content changes have to come from whoever maintains the seed image.